**A conversation between two engineers about Security posture access**

Priya had been asked to pull Security posture results, the Compliance API's assessment of an organization's security controls, and she brought her questions to Tomás.

"What credential does this endpoint take?" she asked.

"A Compliance Access Key, passed in the `x-api-key` header," Tomás said. "It has to cover the organization you're reading, and it needs one of two scopes: `read:compliance_org_data` or `read:org_audit`. Either is enough."

"We have several linked organizations. Can one key read them all?"

"A key for the parent organization can name any linked organization. A key for a single organization can name only that one. In both cases the `organization_id` in the path must be a linked organization's `uuid` from List organizations. Anything else returns 404."

Priya wanted to know how old the data would be. Tomás explained that the controls are evaluated at the time of the request. The top-level `evaluated_at` field records that time in RFC 3339 format and UTC, and it holds for all the controls in the response. He added one limit: the response covers most of the organization's security controls, so she should not label her report as covering every one.

"And the other top-level fields?"

"`type` is always `security_posture`. `organization_id` is the organization's UUID, which is handy once you hold several responses. `comments_status` tells you whether attestation comments were read, meaning the notes people save when they attest to a control. You might see `not_enabled` there. The remaining field, `controls`, holds the results."